"Step 4: ask finance to move us from Build to Scale once traffic grows." A new engineer at a translation marketplace finds this line in an onboarding wiki from mid-2024 and wonders whether it blocks the launch of a Claude-powered quoting feature.

The instruction is out of date. On October 8, 2024, Anthropic deprecated the Build and Scale plans for the Claude API. In their place came one standard feature suite, which was the offering formerly referred to as Build, along with additional features available through sales. So the engineer should rewrite step 4: start on the standard feature suite, and contact sales if the marketplace needs the additional features. Anthropic pointed readers to its API pricing information at https://claude.com/platform/api for more detail.